Anthropic's pre-built document Skills cover PowerPoint, Excel, Word and PDF, but a team's own know-how has to come from the team. That knowledge can be packaged and then created in Claude Code, added under claude.ai settings, or sent up through the Skills API. Once present in the environment, the package behaves like a pre-built one: Claude on a supported model, `claude-haiku-5-5` for instance, applies it automatically to relevant requests. The package is a custom Agent Skill.